`external_storage.failed` and `external_storage.recovered` are the External Storage event types in the Claude API's beta webhooks. `external_storage.failed` refers to an External Storage whose bucket failed Anthropic's check, and `external_storage.recovered` refers to one whose bucket passes that check again. The data of each has `external_storage_id`, an ID of the form `estrg_...`, plus `organization_id` and the deprecated `id`.

```json
{
  "type": "external_storage.recovered",
  "external_storage_id": "estrg_...",
  "organization_id": "<organization ID>",
  "id": "estrg_..."
}
```